A volunteer coordinator at a food bank has an idea on a Monday morning: a simple sign-up app for weekend shifts. He wonders whether he can describe it once and end up with something people can actually open, without hopping between a chat window and a builder all week.

The Softr connector for Claude is built for this. Softr is an AI app builder, and its connector gives Claude direct access to the user's Softr workspace. According to Softr's listing in the Claude marketplace, that access lets a user go from an idea to a working, published app in a single conversation. He would add the connector to Claude, connect his workspace, describe the shift app, and let Claude build inside Softr. Publishing live happens when he asks for it.